An astronomy club's "what's in the sky tonight" bot is a Python container that reaches Claude through Amazon Bedrock. A volunteer moving it to Claude Platform on AWS considers keeping the installed library and overriding the address by hand.

The Python SDK has a client made for this platform. Change the dependency from `anthropic[bedrock]` to `anthropic[aws]`, then construct `AnthropicAWS`:

```python
from anthropic import AnthropicAWS

client = AnthropicAWS()
```

The class being retired depends on the bot's current integration. For `bedrock-mantle` it is `AnthropicBedrockMantle`. For `bedrock-runtime` it is `AnthropicBedrock` or the Bedrock SDK. The base URL, SigV4 service name and required headers differ from Bedrock's, so the address is only one of several things that change. The platform-specific client is in beta, which the volunteer should note in the project's setup instructions.